**How do I make the preview run `yarn dev` instead of `npm run dev`?**

Claude Desktop, Code tab. I may need a different port too.

**Answer:** Edit `.claude/launch.json`, the file where Claude stores the preview server configuration. A basic one looks like this:

```json
{
  "version": "0.0.1",
  "configurations": [
    {
      "name": "my-app",
      "runtimeExecutable": "npm",
      "runtimeArgs": ["run", "dev"],
      "port": 3000
    }
  ]
}
```

For `yarn dev`, set `"runtimeExecutable": "yarn"` and `"runtimeArgs": ["dev"]`. To use another port, change the `port` number to the one your server listens on. The file sits at the root of the folder you selected when starting the session, and it supports JSON with comments, so you can leave a note explaining the change.